A help desk apprentice named Sofia, working for a regional newspaper, has a sticky note with an AWS region and a key on it. In front of her is a form in Claude Desktop, and she wants to know which box takes what and which ones can stay empty.

The form is the credentials card for the Bedrock Mantle provider (Amazon Bedrock's Anthropic-native API surface) in Claude Desktop on 3P, the app's third-party inference setup. It has four connection fields:

- **Credential kind**: **Static API key**, or **Helper script** for a credential helper, an executable that prints the token at runtime.
- **AWS region**: for example `us-east-1`.
- **AWS bearer token**: the Mantle bearer token, entered when the credential kind is **Static API key**.
- **Bedrock base URL**: optional.

Since Sofia holds the key itself, she chooses **Static API key** and fills in the region and token.